**DCF Analysis in the initiating-coverage report**

DCF Analysis, the discounted cash flow part of the report structure in Task 5 of Anthropic's initiating-coverage skill (anthropics/financial-services repository), opens with an explanation of the methodology. Three key assumptions follow. WACC, the weighted average cost of capital, comes with a calculation breakdown. Terminal growth comes with a rationale, and terminal margin comes with a justification. The write-up also discusses the sensitivity analysis and states a DCF value per share, shown in the template as "DCF value: $XX per share".